`messages.count_tokens()` and `beta.messages.count_tokens()` differ on `output_format` in the `anthropic` Python SDK 1.x. The non-beta method still accepts a type, such as a Pydantic model, and raises `TypeError` for a dict. The beta method never took a type. It accepted only the dict form, and in 1.x it has no `output_format` parameter at all, so its schema goes in `output_config`.

```python
# Order is a Pydantic model
client.messages.count_tokens(..., output_format=Order)
client.beta.messages.count_tokens(..., output_config={"format": {"type": "json_schema", "schema": Order.model_json_schema()}})
```